Web fetch, a server tool that Anthropic runs for Claude API requests, has four `type` values.

| Version | What it adds |
| --- | --- |
| `web_fetch_20250910` | earliest of the four |
| `web_fetch_20260209` | dynamic content filtering |
| `web_fetch_20260309` | a cache-bypass option |
| `web_fetch_20260318` | response-inclusion control |

The versions are capability-keyed: old and new are both current, and the choice turns on whether you need the newer capability.